The sole lawyer at a small nonprofit has a few dozen contracts and thinks weekly alerts would be too many. A friend at a large retailer, whose team handles a high volume of agreements, thinks weekly is too slow. Both looked for a frequency setting in the Renewal Watcher template from anthropics/claude-for-legal.

The default cadence is weekly, and the README addresses both situations: high-volume teams should run daily, and small teams can run monthly. So the nonprofit lawyer can choose a monthly run, while the retailer's team should move to daily. Neither will find the schedule inside the template, because the cookbook does not schedule itself. The cadence lives in the deploying team's own workflow engine, the system that triggers the managed agent, and that is where each of them sets how often it runs.